**Asking about purchases with Subtotal: For Shoppers**

Subtotal: For Shoppers is a plugin that lets a user question Claude in plain English about purchases in the retail accounts the user has linked through Subtotal. Its Claude marketplace listing gives three examples of what can be asked: what the user spent at a retailer last month, the user's purchases in a category, and the items in an order.